**What a `null` `programs.efs` can mean**

`programs.efs`, written `Programs.Efs` in the C# and Go SDKs, is where a Claude API user profile reports a customer's Enterprise Frontier Safeguards (EFS) status. It is `null` when your organization isn't set up for programs or when the customer isn't marked as eligible. Python and Rust show this as `None`, Ruby as `nil`, and Java as `Optional.empty()`. The empty value doesn't reveal whether Anthropic declined the profile; on a marked profile, a decline normally reads `rejected`.